The deletion trigger for Sealed Safety Data (encrypted prompts, responses, and model reasoning) in Enterprise Frontier Safeguards (EFS, beta) depends on the bucket type. In Google Cloud Storage, the trigger is object age: the bucket's lifecycle rules delete an object after it's 28 days old and permanently remove it at least a day later. In Amazon S3 on Claude Platform, the trigger is content: Anthropic deletes an object once everything in it is past the retention period of up to 28 days after the request, and old versions and some objects stay longer.